Grade and iterate, the fifth step of Anthropic's launch-your-agent skill for Claude Managed Agents, starts by reading the grader's verdict and the agent's outputs against two references: the rubric and the known-good answer for eval case 1. The comparison goes into a grading table. The next move is picked via AskUserQuestion, exactly one thing is changed, and the run is kicked off again. Editing the rubric is free, whereas a change to the system prompt or the tools creates a new agent version (v2).